Adspirer Retail Ads, a plugin for running Amazon Ads and Walmart Connect retail media from Claude, can create and optimize Sponsored Products campaigns, keywords, bids and budgets, according to its marketplace listing on claude.com. The listing states two conditions on this work. Any new campaign is created in a paused state, and every change to spend requires the user's approval.